The `--add-dir` flag of Claude Code passes an additional directory to a session, and that directory can contribute skills, which are folders containing a `SKILL.md` file of instructions. Claude Code looks inside the passed directory for:

```text
.claude/skills/<skill-name>/SKILL.md
```

Skills found there load for the session that was given the directory. This loading depends on the `project` setting source, which is on by default.